**New to the Claude API here. A response gave me half an answer and then stopped with a refusal. Is that half usable, and did the call use up my rate limit?**

Throw the half away. A refusal (a 200 response with `stop_reason: "refusal"`) can land at two moments. If it comes before Claude has produced anything, `content` is empty and you have nothing to save. If it comes partway through, `content` contains whatever blocks were generated up to that point, and those are incomplete, so discard them.

As for limits: yes, it counted. Rate limits include a refused request whether the refusal arrived before any output or in the middle of it.